Reviewing a colleague's pull request for a meeting-minutes bot, Farah stops at two lines. She wants to know what goes into the signed value sent to Zoom, and why the request asks for the number 9.

Both come from the RTMS example in the Zoom plugin for Claude. RTMS is Zoom's flow for streaming live media, and its first message is a handshake on the signaling WebSocket. The example generates the handshake signature from four inputs: the client ID, the meeting UUID or session ID, the `rtms_stream_id` and the client secret.

```javascript
const idValue = payload.meeting_uuid || payload.session_id;
const signature = generateSignature(
  CLIENT_ID,
  idValue,
  payload.rtms_stream_id,
  CLIENT_SECRET
);
```

The `media_type` field says which media the client wants. The example sets `media_type: 9`, which is audio (1) plus transcript (8). For a bot that writes minutes from speech and text, Farah approves that value.